**`maxmemory-policy noeviction` for `RedisSessionStore`**

`maxmemory-policy noeviction` is the Redis setting to apply when running `RedisSessionStore`, the TypeScript Claude Agent SDK's reference `SessionStore` adapter for session transcripts. A dedicated DB is the alternative. The reason is that eviction will silently drop session data. The adapter's lists are also unbounded and have no expiry of their own, so if you need a TTL, implement it with `EXPIRE` in a subclass.